The `fixtures/` directory in the GitHub repository anthropics/anthropic-sdk-php, home of the Anthropic SDK for PHP, contains shared table-test cases for the streaming accumulator. That accumulator is the code that takes a stream of `message_*` and `content_block_*` events and folds them into one message. Its result is meant to be the same message that the non-streaming endpoint returns, and the directory's README calls these cases "Shared accumulator snapshot fixtures".